Access bundles are a feature of Claude Tag (beta), Anthropic's product that brings Claude into Slack as a teammate. They let a team connect data sources, such as its codebase and issue tracker, in one channel while the electronic health record (EHR), clinical systems and patient communications are inaccessible. Anthropic's September 14, 2026 article lists them among the ways healthcare teams can keep Claude Tag out of systems that hold protected health information (PHI).